**Say Anthropic adds a new `sensitivity_labels` type or a new client name. Do I log an error, guess, or what? Still learning Inference hooks.**

No guessing is needed, because the Inference hooks protocol (Claude Enterprise only) fixes a default for each case. Your AI security server substitutes it and carries on to a verdict:

- A `sensitivity_labels` object whose `type` you don't recognize counts as `not_checked`.
- A `content` object with an unrecognized `type` counts as `not_sent`.
- A new `source.client` value is handled as `null`.
- An unfamiliar `reason` value is also handled as `null`.

Never reject the request because one of these values is new to your code.